**Claude Science work that no Anthropic or customer-managed key covers**

Neither a customer-managed encryption key nor an Anthropic-managed key applies to work that Claude Science members send to their own compute and model services, because it travels straight there and bypasses Anthropic. The destinations in question are members' SSH hosts, Modal account, and scientific model endpoints, and each provider's data handling needs its own review. An organization that prefers to disable them does so in **Organization settings** > **Claude Science**. Desktop app access ended December 16, 2026, or January 8, 2027 for Enterprise.